The `resource` parameter, defined in RFC 8707 (Resource Indicators for OAuth 2.0), explicitly specifies the target resource for which a token is being requested. Model Context Protocol (MCP) clients MUST implement and use it under MCP authorization, version 2026-07-28. The requirement aligns with the recommendation in RFC 9728 Section 7.4. It ensures that access tokens are bound to their intended resources and cannot be misused across different services.